**`user_profile_billing_not_authorized` isn't the only sign of an ended connection**

403 `user_profile_billing_not_authorized` is one of two errors that a customer's access token can draw once their connection has ended in Claude Platform linked billing (beta). A connection is the record that ties a customer's Claude organization to one of your user profiles. The other error is 401 `authentication_error`. The Claude API can return either on each request, and they follow no fixed order.